While budgeting an agent that writes data-cleaning scripts for a climate-sensor network, a developer assumes that a limit of 2048 covers all the advice in one request and counts only the words he can read.

Both assumptions are wrong for the Claude advisor tool (beta, header `advisor-tool-2026-03-01`), where an executor model consults a stronger advisor model mid-generation. The `max_tokens` value on the `advisor_20260301` tool definition in the Messages API measures the advisor's total output, with thinking and text added together. It also applies to each advisor call independently. Calls within one request do not draw down a common pool.

With the value at 2048, a request in which the executor consults the advisor three times allows each of the three calls up to 2048 tokens. His estimate should multiply the cap by the expected number of calls.